**Is there sample code for wiring Claude's computer use tool to a VNC desktop, and could I deploy it as is?**

A sample exists, but it isn't production code. The claude-quickstarts repository has a minimal VNC example in Python and TypeScript at https://github.com/anthropics/claude-quickstarts/tree/main/computer-toolset, meant as a reference for writing your own driver.

The class behind it is `BetaAbstractComputerToolset20260801`, the beta class for the computer use tool in the Claude Python and TypeScript SDKs. A driver, the code that operates the desktop, is a subclass with one method for each tool it supports, such as `screenshot` or `left_click`. There are 17 tools in total. The recommended starting point is a partner's driver, so check whether one fits before writing your own.